**Measuring spend with `usage.output_tokens` to size a task budget**

`usage.output_tokens` in a Claude Messages API response counts text, thinking and tool calls, and it is the basis for sizing a task budget (the beta advisory token allowance for an agentic loop). Run a representative sample of tasks without `task_budget` set. For each task, sum this value over every request in the loop, then add the tokens of tool results appended between requests.

```python
# Python SDK
client = anthropic.Anthropic()

response = client.messages.create(
    model="claude-opus-5-6",
    max_tokens=4096,
    messages=[{"role": "user", "content": "Review the codebase and propose a refactor plan."}],
)
print(response.usage.output_tokens)
```